"Stop and report" opens the instruction that confines Claude Sonnet 5.5 to explicitly requested coding changes. When limiting scope is the goal, this one paragraph goes into the system prompt by itself:

```text
When the work the user asked for is done and checked, stop and report. Don't add features, tests, files, docs, or refactors that weren't asked for. If you think one would help, mention it at the end instead of doing it.
```

At `xhigh` and `max` effort, it reduces unrequested additions such as tests and documentation, and changes come out smaller overall.